The connection dropped while a ferry operator's developer was saving new instructions for a timetable assistant. She sent the identical request again and got a conflict error, although the stored instructions already matched her text word for word.

The assistant is an agent in Claude Managed Agents, and her `POST /v1/agents/{id}` carried `version`, the optional field that enables optimistic concurrency:

```json
{"version": 6, "system": "Answer questions about winter sailings."}
```

The first attempt had gone through and moved the agent to version 7. The resend still said 6. An update whose `version` doesn't match the agent's current version returns a 409, and that holds even when the fields sent already equal the stored values. Matching content does not excuse a stale number. The remedy is to re-read the agent with `GET /v1/agents/{id}`, take the current `.version` and retry with it.